A plant manager at a bottling company likes the idea of adopting a connector that a volunteer wrote for their ERP, but asks a fair question first: who fixes it when it stops working?

The Claude for Manufacturing plugin's access ladder lists a repercussion for landing on Tier 2, a community or third-party MCP server: "you own it the moment it breaks, without having written it." The ladder's maintainer entry for this tier reads "Nobody, unless you fork it."

There are two ways to handle that. One is to fork the server into the customer's control. The other is to budget for the day the vendor changes its API and the maintainer has moved on. Whichever is chosen, the custom-connector skill says the customer must hear about this before the server is wired in, not after.